Maintainers of an open-source library voted to switch from tabs to two spaces. One of them wants a short Python script that fixes the triage agent's saved style note, and he knows several agent sessions may be writing to that note while the script runs.

The note is a memory in a Claude Managed Agents memory store, a beta feature that keeps information across sessions. The update call accepts a `precondition` that guards against overwriting a concurrent write. With `mem` as the memory that was read and `store` as its store:

```python
client.beta.memory_stores.memories.update(
    memory_id=mem.id,
    memory_store_id=store.id,
    content="CORRECTED: Always use 2-space indentation.",
    precondition={"type": "content_sha256", "content_sha256": mem.content_sha256},
)
```

The hash comes from the memory's `content_sha256` field. The edit is applied only when the stored hash still equals that value. If it doesn't, the script reads the memory again and retries with the fresh state.